**Business context records in the Business Context Skills - Automations.app plugin**

Business Context Skills - Automations.app is a plugin listed in the Claude marketplace. Its listing describes 12 business context skills that cover shared business knowledge, KPI (key performance indicator) definitions, account mapping, audience context, currencies, targets, reporting rules, privacy and AI-agent analysis. Three of these skills deal with recording business knowledge, checking it and summarizing it for an assistant.

Recording is the job of `business-context-intake`. It takes business notes and turns them into clear, reusable context records. According to the listing, those records hold facts, evidence, scope, an owner and effective dates.

Checking falls to `business-context-conflict-freshness`. This skill audits business definitions, targets and notes, looking for conflicts in scope, approval, version and effective dates. It then drafts a resolution plan. Scope and effective dates appear in the descriptions of both skills: intake writes them into a record, and the audit examines them for conflicts.

Summarizing is handled by `business-context-agent-brief`, which prepares a business context brief for an AI assistant. The listing calls the brief concise and scoped, and it names three inputs: authorized facts, metric definitions and assumptions.

Each of the three skills therefore ends in a different product. Intake yields reusable context records, the conflict and freshness audit yields a draft resolution plan, and the agent brief skill yields a short document whose reader is an AI assistant.